**Q: A colleague mentioned that Zoom's Windows SDK can hand you a mask that cuts people out of their backgrounds. That sounds neat, but what would anyone actually build with it?**

The feature is alpha channel mode, which supplies a mask for removing participant backgrounds from raw video frames. Meeting hosts with a raw streaming token can enable it. The Zoom plugin's Windows Meeting SDK raw video capture guide, in Anthropic's knowledge-work-plugins repository, lists four uses:

1. **Custom virtual backgrounds** replace participant backgrounds with custom scenes.
2. **Mixed reality** renders participants in 3D virtual environments.
3. **A green screen alternative** removes backgrounds without a physical green screen.
4. **Video compositing** layers participants over other content.